**Q: My understanding is that the `contract` skill in the Turbooffice plugin only works on offers my side wrote. What about ones that come from the other party?**

It works on both. The `contract` skill in the Turbooffice plugin for Claude handles any offer that already exists in TurboOffice, described in the listing as "ours or theirs," together with everything done to that offer afterward. That includes a change to its terms, whatever the request happens to call the change. One example request from the listing is "move closing on the Brooks contract to Aug 19". Ending an offer and recording a contract are actions that wait for your approval.